Schemas and message threads are two cases in which server-side fallback makes no promise of another attempt. This beta Claude Messages API feature usually reruns a refused request on a fallback model. With structured outputs or strict tool use, a refusal can arrive with no further fallback attempt. On a message thread, the API might skip a fallback model. The thread case also reaches code that uses the SDK's beta tool runner, because the runner uses a thread by default.